**Right now I join all my files with blank lines and send one big string. Where should filenames go so Claude can tell the files apart?**

Put each filename in a `<source>` subtag. When a prompt for current Claude models (Claude 4.6 and later models, and Claude Haiku 4.5) holds multiple documents, wrap each in `<document>` tags, with the text in `<document_content>` and with `<source>` and other metadata as subtags. The task follows the closing `</documents>` tag.

```xml
<documents>
  <document index="1">
    <source>annual_report_2023.pdf</source>
    <document_content>
      {{ANNUAL_REPORT}}
    </document_content>
  </document>
  <document index="2">
    <source>competitor_analysis_q2.xlsx</source>
    <document_content>
      {{COMPETITOR_ANALYSIS}}
    </document_content>
  </document>
</documents>

Analyze the annual report and competitor analysis. Identify strategic advantages and recommend Q3 focus areas.
```

Your code replaces each double-brace placeholder with that file's content.